An ID of the form `uprof_...`, such as `uprof_011CZkZCu8hGbp5mYRQgUmz9`, identifies a user profile in the Claude API, meaning a record of an end-user, company or other entity that a platform serves. When you want to fetch that profile with Get User Profile, this string goes into the URL path. It fills the endpoint's single path parameter, `user_profile_id`, in `GET /v1/user_profiles/{user_profile_id}`.